**The `quote-build` skill**

`quote-build` is a skill in the Claude for Manufacturing plugin that produces the quote for a make-to-order job. It works from the intake form, comparable prior jobs and cost history, and it traces every number to where that number came from. Its description lists the requests it is meant for: "build the quote," "price this job," "what should we charge," "quote this RFQ," and "the customer came back on price." An RFQ is a customer's request for a quote.